Two people at a language school disagree about how many sign-ups came from paid search. One pulled a report based on how each visitor first arrived, the other a report based on individual visits, and the totals don't match. The ga4-acquisition-scope-bridge skill in GA4 Skills by Automations.app, a read-only Claude plugin for Google Analytics 4 (GA4), addresses this case. Automations.app describes it as reconciling GA4 acquisition reports by first-user, session and event attribution dimensions, and diagnosing why source/medium, campaign and channel totals answer different questions. Since the two colleagues used the first-user and session views, the skill is meant to line those reports up and show which question each total answers.